Claude Console API keys count as another organization's keys when a program uses them inside a session behind Claude Code's self-hosted Agent Proxy, the HTTPS proxy that runners and sessions connect to. The reason is that sessions run in your claude.ai organization, not in your Console organization. A Claude API call that a program in such a session makes with another organization's key, including one of your own Console keys, can fail with a 403.